A cloud engineer at an insurance company reaches Claude through Claude Platform on AWS. She has copied a colleague's command for checking a self-hosted environment's job queue, but it targets `api.anthropic.com` with a bearer API key, while she holds AWS credentials.

On Claude Platform on AWS, the beta Poll for Work endpoint uses a regional host, SigV4 request signing and a workspace header:

```bash
curl https://aws-external-anthropic.$AWS_REGION.api.aws/v1/environments/$ENVIRONMENT_ID/work/poll \
    -H 'anthropic-version: 2026-10-21' \
    -H 'anthropic-beta: managed-agents-2026-04-01' \
    --aws-sigv4 "aws:amz:$AWS_REGION:aws-external-anthropic" \
    --user "$AWS_ACCESS_KEY_ID:$AWS_SECRET_ACCESS_KEY" \
    -H "x-amz-security-token: $AWS_SESSION_TOKEN" \
    -H "anthropic-workspace-id: $ANTHROPIC_AWS_WORKSPACE_ID"
```

Her access key pair goes to `--user`, the session token goes in `x-amz-security-token`, and `anthropic-workspace-id` names the workspace. The region appears in both the URL and the `--aws-sigv4` string. Calling it directly is optional, as the pre-built environment worker in the SDKs and CLI polls automatically.